**`/fast` in interactive sessions on Agent Platform**

`/fast` is the Claude Code command that turns on fast mode, the lower-latency, higher-cost configuration. On Google Cloud's Agent Platform it has to be run in each interactive session. In the terminal, select Opus 5.6 or Fable 5.2 in `/model` first, then run `/fast`. If the current model has no fast mode on Agent Platform, the command switches the session to one of those two models. The model must run in the global region or the US or EU multi-region.